**One model short of the Claude API**

A single omission, Claude Mythos Preview, separates two cloud platforms from the Claude API when it comes to summarizing a conversation in flight. The remaining 17 models are all there: Haiku 5.5; Sonnet 4.6, 5, 5.5, 5.6; Opus 4.6, 4.7, 4.8, 5, 5.5, 5.6; Mythos 5, 5.1, 5.2; and Fable 5, 5.1, 5.2. The two platforms are Claude Models on Google Cloud (Google managed) and Microsoft Foundry (hosted on Anthropic), and the capability is background compaction, in beta on the Messages API under `compact-2026-09-04`.